Twice a year, a translation bureau reshuffles its linguists into new teams, and their Claude permissions lag behind for weeks. The bureau uses claude.ai through a Claude Enterprise organization. Its developer already has the new team lists in a scheduling tool and wants Claude's people and team assignments to follow them automatically.

User management is the feature for this. It manages a Claude Enterprise organization's members and groups, and it does so with the Admin API. Each member has one organization role, such as primary owner, organization owner or user. Groups connect members to custom roles, and they belong to the parent organization, which holds a company's linked organizations.

To build the sync, the developer first gets an Enterprise Admin API key, which manages the organization through the APIs its scopes cover. The program then reads the team lists and updates members and groups through the Admin API.